The Claude API lists interleaved thinking, meaning reasoning between tool calls, as available for the same models in the Messages API and in Managed Agents:

- **Fable:** Claude Fable 5.2, 5.1 and 5
- **Mythos:** Claude Mythos 5.2, 5.1, 5 and Claude Mythos Preview
- **Opus:** Claude Opus 5.6, 5.5, 5, 4.8, 4.7 and 4.6
- **Sonnet:** Claude Sonnet 5.6, 5.5, 5 and 4.6
- **Haiku:** Claude Haiku 5.5

Claude Opus 4.5 and Claude Haiku 4.5 are beta only, on the Messages API, and need the deprecated extended thinking.